**Our sandbox blocks outside web pages, Anthropic's price list included, but I do have our organization's Claude spend and token reports. Is that enough to get rates?**

It is enough for effective realized rates, meaning what the organization paid per token. Read two Usage and Cost Analytics API reports over the same range:

```
GET /v1/organizations/analytics/cost
GET /v1/organizations/analytics/usage
```

Divide each cost amount, which is in cents, by the matching token count. Put both ends of the range on UTC midnights, keep `ending_at` at or before the earlier `data_refreshed_at` value, group the reads consistently and drop `priority` rows. For a model with long context pricing, the result still needs checking against the Pricing page before use. This is the fallback for when the Pricing page is unreachable, so say in your report that the fetch failed.